**I generated the CA offline, so its key never lands in the cluster, right? This is for an MCP tunnel on Claude Enterprise.**

Not necessarily. Creating the certificate authority (CA) yourself doesn't by itself keep the key out. Under the "your own CA" option, the CA key is in the deployment, just as it is under the setup token option, and the tunnel stack's setup component issues and renews the server certificate. Only the "your own server certificate" option leaves the CA key in your own certificate system. If the key must stay out of the deployment, choose that option, and accept that issuing, checking and renewing the proxy's server certificate become your tasks.